**Q: I'm new to Zoom Scribe. The docs and the quickstart seem to send files differently in fast mode. Am I misreading them, and how would I know if I got it wrong?**

You are reading them correctly. The Zoom plugin's Scribe troubleshooting guide (in anthropics/knowledge-work-plugins) flags a request-shape mismatch in fast mode, Scribe's synchronous transcription mode. The docs show a JSON body with a `file` URL, while the official quickstart also proxies multipart upload and forwards a `FormData` request.

The guide gives two symptoms of the mismatch. The browser request stays pending for a long time, and the backend eventually returns a timeout or an empty upstream reply. If you see both, look at which request shape each part of your app is sending.